An Android or iOS app that wants to present a Zoom Virtual Agent campaign can load the campaign URL inside a WebView or WKWebView. Customer context, including `language`, the customer's name and profile fields, gets injected into it, while exit and handoff messages are routed back into the native app's state. This approach is what the Zoom plugin's virtual-agent skill recommends under the name native mobile wrapper; the plugin is partner-built for Claude and lives in anthropics/knowledge-work-plugins.